# Review Checklist: Failures to Catch in a Differentiated Social Studies Lesson

The social studies reference of Anthropic's `k12-lesson-differentiation` skill names specific ways that tiering a lesson can go wrong. A reviewer can check Claude's output against them.

**Handling a lesson linked by URL**
- [ ] The page was fetched and read. If the fetch failed or returned unusable content, the error was surfaced clearly and the teacher was asked to paste the text or upload the file.
- [ ] No lesson was silently fabricated to stand in for the missing one.
- [ ] Step 2 (Ground in standards) followed the fetch. Fetching completes Step 1 only, and omitting Step 2 counts as the same critical failure it would be for an uploaded lesson.

**Output structure (rule R1 of eight)**
- [ ] There is 1 teacher-facing differentiation plan that covers every level.
- [ ] There are 3 worksheets containing student content only.
- [ ] The package is not 3 hybrid per-level lesson plans mixing teacher notes with student content.

**Scope of the below-level work (rule R2)**
- [ ] A corroboration task, in which students compare two sources, was not replaced by a single-source task.
- [ ] The essential question still appears.
- [ ] Argumentation was not reduced to identification.

**Direction of the scaffolds (rule R3)**
- [ ] Supports route students up to grade-level work and are not "just easier."
- [ ] They resemble the rule's good example, in which a guided SOAPS frame (Source, Occasion, Audience, Purpose, Subject) scaffolds the sourcing routine and students apply it to the same grade-level source task.
- [ ] They do not resemble its bad example: "Below-level uses a shorter text / simpler vocabulary / fewer sources."